A response `id` on the Claude API can double as a lookup key. If the request behind it opted in, a lightweight fingerprint of that request is stored under the `id`. A follow-up request supplies the value as `diagnostics.previous_message_id`, has its own fingerprint built, and is matched against the stored one. Where the two first differ is described in the `diagnostics` object attached to the new response. This mechanism for explaining prompt cache misses is called cache diagnostics.